# What changes in the response depends on the model you are leaving

Claude Opus 5.6 thinks on every Messages API request and, by default, returns its `thinking` blocks empty. Those blocks hold two things: the reasoning, and progress updates, meaning text between tool calls that goes beyond a sentence or two. Briefer remarks between tool calls still come as `text` blocks. How this affects an application depends on the behavior it was built around.

| Starting model | Old behavior | On Claude Opus 5.6 |
|---|---|---|
| Claude Opus 5, 4.8, 4.7, 4.6, 4.5, 4.1, Claude Sonnet 5 | All text between tool calls is in `text` blocks | Longer text moves to empty `thinking` blocks and may vanish from the interface, with no error |
| Claude Opus 4.8, 4.7, 4.6, 4.5, 4.1 | Thinking is off unless requested | Any response can open with a `thinking` block |
| Claude Opus 4.6, 4.5, 4.1 | Reasoning is summarized by default when thinking is on | Reasoning is hidden by default |
| Claude Sonnet 5.5 with `between_tools` | Up-front thinking is off, and each progress update has a summary | The type returns a 400 error |

The second row breaks parsers. `content[0].text` no longer reliably finds text, and neither does a stream handler that takes the first block to be text, so select blocks by `type`.

The display losses in the other rows are fixed through the `display` field. An application that showed reasoning summaries from Claude Opus 4.6 passes this, in Python:

```python
thinking = {"type": "adaptive", "display": "summarized"}
```

A former `between_tools` application can use adaptive thinking with that value or with `"updates"` (beta, header `thinking-display-updates-2026-08-18`), which summarizes only progress updates.